**Does the commercial-legal plugin check for conflicts when I open a matter, or handle retention after I close one?**

It does neither. The matter-workspace skill of the commercial-legal plugin (anthropics/claude-for-legal) lists both among the things it does not do. On conflicts, it says: "Conflicts are the practitioner's/firm's job; the intake captures what the user declares." The intake is the short interview run when a matter is created, so it records your answers and runs no conflicts check on them.

Retention is also left to you. Closing a matter archives it and does not delete it, and the skill treats retention policy as out of scope.